# Before and after: the Claude Code terminal in December 2026

A developer on a Linux GNOME desktop, running Claude Code in fullscreen in the foot terminal, updated past 2.1.353 (December 18, 2026) and 2.1.354 (December 21, 2026). Four differences had four explanations.

**The screen moved less.** GNOME was set to reduce motion, and version 2.1.354 changed most animations on Linux to hold still in that case. To restore them, the developer opened `/config` and turned off "Reduce motion".

**A familiar line had gone.** The "Sandbox blocked" line above the input was removed in 2.1.354. Blocked sites showed instead under the command that was blocked. When a background command ended, its notice gave the number of blocked sites.

**The pointer changed shape.** Version 2.1.353 added a hand pointer over buttons and links in fullscreen for Ghostty, kitty and foot. It also added fullscreen tooltips that show a link's address on hover. A colleague on a third-party provider saw neither, because both features exclude those providers.

**Refusing took one shortcut.** With several prompts waiting, the developer pressed `ctrl+x d`, added in 2.1.353. It denied the blocked site or command and went on to the next prompt.

| Observation | Version |
|---|---|
| Still animations under GNOME reduce motion | 2.1.354 |
| No "Sandbox blocked" line | 2.1.354 |
| Link tooltips and hand pointer | 2.1.353 |
| `ctrl+x d` | 2.1.353 |